**Borrowing the live key for an afternoon of front-end work**

The itinerary panel of a hiking-trip planner renders badly, and the developer wants to watch real Claude replies arrive in his browser while he fixes it on his own machine. The quickest route appears to be copying the key that the live site's server uses.

A separate key fits this job. For developing or debugging with the Anthropic TypeScript SDK in a browser on your own computer:

1. Use a Developer API key scoped to one workspace.
2. Pick a workspace that holds no production data.
3. Set a short key expiration when creating the key.

A credential in a page's code can be copied by anyone able to open the page and used for anything it allows. He also sets the `dangerouslyAllowBrowser` client option to `true`, because browser support is off by default. The deployed planner still calls the Claude API from its back end.